Bundles are not the Claude Tag tool for instructing Claude in one Slack channel or one workspace. A Bundle is a named set of access with optional instructions, and it suits cases such as sharing the same access across several channels. For instructions aimed at a single channel or workspace, change its Claude Tag settings instead. Teams that already use Terraform have a further option, which is to manage Claude Tag with Terraform. The Claude Tag API is in beta and available only to Claude Enterprise organizations.